`AWS credentials expired or invalid` is a Claude Code authentication error that means your AWS session token has expired or was rejected. Claude Code prints it when Claude Platform on AWS or the Mantle endpoint answers a request with HTTP 401, since a 401 is how those two providers signal an expired security token. The message starts with that fixed phrase, continues with an action hint that depends on your setup, and ends with the underlying status, as in `API Error: 401 ...`. Before v2.1.273, the message appeared only when `awsAuthRefresh` was configured.